**An experiment that rerolls on every request**

A beekeeping advisor app tests two request configurations, and its experiment code picks one at random for each API call. First questions succeed, but some follow-ups fail with a 400 error that lists field names.

The app uses message threads, a Claude API beta (header `message-threads-2026-08-12`) in which the server keeps the conversation between turns. A thread stores three things: the conversation that the API sends to the model, the `system` and `tools` from the create request, and a fingerprint of the fixed fields, which must keep the same values on later turns. Each later request is checked against that fingerprint. If a fixed field differs, the API returns `thread_fingerprint_mismatch`, and the message names the fields.

Pick the configuration once per conversation and reuse it. To change a fixed field deliberately, start a new thread with the full conversation and this parameter:

```json
"thread": {"type": "create"}
```